**As an admin, what do I get out of my team sharing Cowork plugins?**

Anthropic's claim is that you get time back. As a team builds and shares Cowork plugins (bundles of skills, connectors, slash commands, and sub-agents), Claude becomes what Anthropic calls "a cross-functional expert." The context that the team puts into its plugins gets baked into every relevant interaction. The result, according to Anthropic, is that leaders and admins can spend less of their time enforcing processes and more of it improving those processes.